`cost_optimization/assets/policy_manual.md` is a file in the anthropics/claude-cookbooks GitHub repository that holds a fictional document titled "Acme Insurance — Auto Claims Adjudication Manual (Internal)". It is sample data. The manual is written like an insurer's internal claims rulebook, with form numbers, dollar thresholds, depreciation rates for vehicle parts and caps on hourly repair labor. Every one of these values is illustrative and was made up for the example, so none of them is a real insurance rule.